# Which Agent SDK Workshop Breakout Should You Pick?

A breakout in Anthropic's Agent SDK workshop (`anthropics/agent-sdk-workshop`, under `02-breakouts`) is an exercise in which you assemble an agent for one use case from pre-built tools and sub-agents. There are six to choose from. Find the statement below that describes you.

**"I have never done a breakout."** Start with `00-warmup/`. Its task is the same briefing task that the workshop's guided demo uses.

**"My job is workflow automation, productivity or internal tools."** Choose `chief-of-staff/`, where the agent prepares meetings, drafts email and produces exec briefings.

**"I work in support or CX, or on a customer-facing product."** Choose `customer-support/`. That agent triages tickets, grounds its responses in a knowledge base and judges when to escalate.

**"Observability, infrastructure or platform reliability is my area."** Choose `sre-agent/`, which covers investigating incidents, executing runbooks and correlating deploys.

**"I am in sales ops, revenue or account management."** Choose `account-intelligence/`. Its agent reviews accounts before renewal and detects churn risk.

**"I already know what I want to build."** Choose `freeform/`, a blank canvas that gives you the full component library for a use case of your own.

The four middle options match a scenario to a line of work, while `00-warmup/` and `freeform/` depend on your situation. A reliability engineer who has not tried a breakout still fits the "start here" advice for `00-warmup/`, and `sre-agent/` is the one that matches that engineer's field. An account manager who arrives with an idea unrelated to renewals or churn fits the description of `freeform/`.